**Forum reply: "I pushed a fix to my skill and the agent still follows the old steps"**

> My Claude Managed Agents session (agent on `claude-opus-5-6`, cloud sandbox) mounts our repo. I corrected a skill twenty minutes ago on my `fix-changelog` branch, and nothing changed. Do I have to upload it somewhere?

No upload is needed. In Claude Managed Agents (beta, header `managed-agents-2026-04-01`), a skill is a directory of instructions built around a `SKILL.md` file. When a session mounts a `github_repository` resource, the platform scans `.claude/skills` at the repository root and offers each skill it finds to the agent. Those skills need no entry in the agent's `skills` array (`Skills` in C# and Go).

Two other things explain what you saw.

The first is timing. That scan happens once, as the session starts. Your commit landed afterward, and commits pushed mid-session aren't picked up. Create a new session to load the corrected version.

The second is the branch. A new session discovers skills from whatever the mount has checked out. If the resource sets `checkout` (`Checkout` in C# and Go) to a branch or commit, that version is used. If it sets nothing, you get the default branch, where your fix doesn't exist yet. Either point `checkout` at `fix-changelog` or merge first.

If the new session shows no repository skills at all, confirm that the agent still has the `read` tool from the agent toolset. It is on by default, and discovery relies on it. The agent starts with each skill's name, description, and sandbox path, then reads `SKILL.md` and any bundled scripts and resources when a task matches. With `read` disabled, no repository skills load.

Keep in mind that whichever branch you choose is loaded with no review step, so mount only a repository you trust.